Every call from a robotics team's internal code-review bot goes through the Default Workspace, because nobody ever created another. The team's admin now tries to enable Enterprise Frontier Safeguards (EFS), a beta on Claude Platform, and can't select it there.

That is expected: the Default Workspace can't use EFS. The bot's traffic needs a separate workspace, either newly created with the **Enterprise Frontier Safeguards** card selected or an existing one switched over on the Data retention page of the Claude Console.

One check comes before selecting the card on any workspace. A workspace that handles protected health information (PHI) must not be moved to EFS.

Should the Console show an **Ineligible** badge on the card, the admin reads that badge's tooltip. It gives the reason and explains what to do next.